`/advisor` received a text form in Claude Code 2.1.260, intended for the desktop app, Remote Control and other headless (`-p`/Agent SDK) sessions. It has three spellings:

```
/advisor
/advisor <model>
/advisor off
```

A second command, `/reload-plugins`, was added to headless sessions in that version, so it appears in the Claude Code Desktop and SDK command lists.